**`bwrap` errors about mounting `/proc` in a dev container**

When Claude Code starts in a dev container but each sandboxed command fails with a `bwrap` error about mounting `/proc`, the container may lack privileges that the sandbox needs. Under the Claude Code HIPAA settings example no fallback exists, because of `allowUnsandboxedCommands: false`. Startup usually succeeds anyway, so running a command is the test to use. The remedy, once the administrator has read what the weaker mode gives up, is a copy of the settings for those containers that changes one key from `false` to `true`: `sandbox.enableWeakerNestedSandbox`.